The `middleware` setting in the Anthropic Python, TypeScript, Ruby and PHP SDKs, and the `Handlers` setting in the C# SDK, each take a list when a client is created. The list holds middleware, the code that runs before a request is sent and after its response is received. With two middleware, the forms are:

```text
Python:            middleware=[first, second]
TypeScript, Ruby:  middleware: [first, second]
PHP:               'middleware' => [$first, $second]
C#:                Handlers = [first, second]
```